**Wondering about the pause after pressing send**

A school librarian uses Claude to draft reading lists. Each time she sends a message, there is a short moment in which the AI appears to be "thinking." Students have started asking her what is going on in that gap, and she has no good answer. She has only a short break between classes to find one.

Claude Academy has a video tutorial on exactly this question. It is titled "What happens when you talk to AI?" and runs 5 minutes. The video walks through what is going on under the hood after a person sends a message to an AI. She can watch it at https://academy.claude.com/tutorials/what-happens-when-you-talk-to-ai. Its starting point is that AI models like Claude work by prediction.